# How to require Claude Code plugins for one repository

A marketplace is a catalog that Claude Code installs plugins from. When only the contributors to a single repository need certain plugins, declare both the marketplace and the plugins in that repository's `.claude/settings.json` rather than in organization-wide managed settings.

**1. Add the two keys.** `extraKnownMarketplaces` registers the marketplace, and `enabledPlugins` names each plugin as `plugin-name@marketplace-name`.

```json
{
  "extraKnownMarketplaces": {
    "your-marketplace": {
      "source": { "source": "github", "repo": "your-org/your-marketplace" }
    }
  },
  "enabledPlugins": {
    "code-formatter@your-marketplace": true
  }
}
```

If you are rolling out a bundle of plugins with dependencies, the bundle plugin is the one to list in `enabledPlugins`.

**2. Make sure the folder is trusted.** Claude Code ignores the repository's `extraKnownMarketplaces` entries in an untrusted folder and prints no message about it. An interactive session registers the marketplace once the contributor accepts the workspace trust dialog for that folder. A non-interactive `-p` run honors the entries only if that trust was accepted interactively earlier, or if you set the folder's `hasTrustDialogAccepted` flag in `~/.claude.json`.

**3. Have each contributor install.** Listing a plugin in the repository's `enabledPlugins` doesn't install it. After the marketplace is registered, every contributor runs:

```bash
claude plugin install code-formatter@your-marketplace --scope project
```

Before that command is run, the **Errors** tab of `/plugin` can show a line that ends in `isn't installed here`.

**An exception for local marketplaces.** The install command is unnecessary when a local `directory` or `file` marketplace lists the plugin with a relative-path `source`. When the marketplace's own `directory` or `file` source is a relative path, Claude Code resolves it against the repository's main checkout. Sessions started from a git worktree resolve it there too, so all worktrees use one marketplace location.